For months, Dario, a freelance designer embedded with a client's web team, has pulled plugin updates in Claude Code from a community catalog. This week the catalog stopped refreshing, though he changed nothing on his side.

What changed was the client's managed settings, the configuration an administrator deploys for Claude Code. The administrator tightened `strictKnownMarketplaces` (the allowlist of marketplace sources) or `blockedMarketplaces` (the blocklist). A marketplace, meaning a catalog Claude Code installs plugins from, gets no exemption for having been added earlier: the policy applies on every refresh. One that was registered before the rules became stricter stops refreshing as well.

Running a marketplace `update` shows the cause, `Marketplace source '<source>' is blocked by enterprise policy`. Dario can ask the administrator to allow that source, or add an allowed source if the message lists any.